Messages API prompt caching, enabled with the `cache_control` field, carries the status Available for all models on every one of the seven platforms listed for it:

- Claude API
- Claude Platform on AWS
- Claude Models on Google Cloud (Anthropic managed)
- Claude Models on Google Cloud (Google managed)
- Amazon Bedrock
- Amazon Bedrock (bedrock-runtime)
- Microsoft Foundry

The feature lets the API resume from a prefix of a prompt, which reduces processing time and cost for prompts with consistent elements.